Whether a company builds on Amazon, Google or Microsoft infrastructure, it has a route to the same legacy Sonnet model. On the Amazon side there are three options: Amazon Bedrock, Amazon Bedrock (bedrock-runtime) and Claude Platform on AWS. Claude Models on Google Cloud comes in a Google managed form and an Anthropic managed form. Microsoft Foundry is the sixth option, and the Claude API is the seventh. Each of them offers Claude Sonnet 5.5, which has the status Active (legacy).